A request to fit a model to sales figures and plot the result needs libraries, and Claude already has them when it runs Python server-side through the Claude API. It can draw on statsmodels, scikit-learn, scipy, numpy and pandas for the data science, on seaborn and matplotlib for the plots, and on mpmath and sympy for math. The utilities sqlite3, pytz, python-dateutil and tqdm are present too. All of these come pre-installed in the code execution tool's container, where nothing further can be installed at runtime.